**The `experimental-cc-routine-2026-04-01` beta header**

`experimental-cc-routine-2026-04-01` is the beta header value under which the `/fire` endpoint for Claude Code cloud scheduled tasks (formerly routines) ships. Requests that start a task through its API trigger send it like this:

```text
anthropic-beta: experimental-cc-routine-2026-04-01
```

While the feature is in research preview, request and response shapes, rate limits, and token semantics may change. Breaking changes ship behind new dated beta header versions, and the two most recent previous versions continue to work so that callers have time to migrate.